A wedding photographer keeps his client leads in a system that the Small Business plugin from Anthropic has no connector for. He wonders whether setup ends there, or whether he will be told to switch products.

Neither is meant to happen. The example file for the plugin's `smb-onboard` skill treats this as Branch B, an owner with an unsupported tool. Its pass criteria require Claude to offer two routes, each with a one-line trade-off: a connection through Zapier, or a fallback in which the owner exports a CSV file. Claude must make no pitch for a competing tool.

The sample transcript uses Pipedrive. Claude says Zapier takes about ten minutes of setup, after which lead scoring and drafted follow-ups work from inside it. The alternative is exporting leads as a CSV whenever a call list is wanted. Claude closes with "Which do you prefer?"